**Pull request: add `CopyFileTo` and request tracing (Anthropic C# SDK)**

**What this adds.** A helper that downloads a file from the Claude API into whatever `Stream` the caller supplies, so the export job and the tests can share one code path.

```csharp
using System.IO;
using System.Threading.Tasks;
using Anthropic;
using Anthropic.Models.Files;

static async Task CopyFileTo(AnthropicClient client, string fileId, Stream target)
{
    FileDownloadParams parameters = new() { FileID = fileId };
    using var response = await client.Files.Download(parameters);
    using var contentStream = await response.ReadAsStream();
    await contentStream.CopyToAsync(target);
}
```

The export job opens its target with `using var fileStream = File.Open(path, FileMode.Create);` and passes `fileStream` as the third argument.

**Why the helper works with streams.** `client.Files.Download` returns `HttpResponse`, the type the SDK uses for binary responses. Those are API responses that shouldn't necessarily be parsed, with non-JSON data as the typical case. The content comes out through `ReadAsStream()`, and `CopyToAsync` can write it to a file or to any other `Stream`.

**Request object.** `FileDownloadParams` needs the `Anthropic.Models.Files` import, and its `FileID` property carries an identifier such as `file_011CNha8iCJcU1wXNR6q4V8w`.

**Tracing.** The tracer provider setup gains `AddSource("com.anthropic.sdk.csharp*")`. With the SDK's sources added, OpenTelemetry receives a span for every request the SDK sends.

**Out of scope.** A reviewer asked for request logs. The SDK offers no option for logging, so that work needs a middleware made with `Handler.Create()` and placed in `Handlers` at client creation. It will follow in a separate change.